**After a long think, my counter shows a tiny number. I overwrite it on each event.**

*Using `estimated_tokens` from the `thinking-token-count-2026-05-13` beta header on a Claude API stream. Also, it freezes now and then.*

Overwriting is the bug. A single value covers only the approximate reasoning tokens produced since the prior estimate, so the total has to be accumulated. An event without an estimate has `null`, which should add nothing. In Python, with `delta` as the parsed JSON of a `thinking_delta`:

```python
estimate = delta.get("estimated_tokens")
if estimate is not None:
    total += estimate
```

Values of 150, `null`, and 90 give a total of about 240. The freezes are expected, because estimates aren't sent on a fixed schedule. A gap between two of them is no sign that the response has stalled.